**Q: A colleague's code imports `DefaultHttpxClient` and calls `to_dict` on Anthropic SDK objects. Are those official, and what connection limits does the Python client default to?**

They are part of the Anthropic Python SDK. Version 0.24.0 (2024-04-09) added `DefaultHttpxClient` and its asynchronous counterpart `DefaultAsyncHttpxClient`, and it gave the SDK's model objects the `to_dict` and `to_json` helper methods. The connection defaults had changed five days earlier: version 0.22.0 (2024-04-04) raised the default HTTP `max_connections` to 1000 and `max_keepalive_connections` to 100. Your colleague's code needs 0.24.0 or later, which also postdates that increase in the defaults.